**A result with only two passes behind it**

If a chosen result of an eval-based Claude API latency search has been through two full passes, it is reported as provisional. A configuration that was not chosen needs less: one pass is acceptable as long as it is marked indicative. Passes that remove kept changes one at a time add to the tally of each configuration they include, and the final re-run adds one more. The standard behind these labels is three full passes for each result and for the baseline (the current setup).